**Q: My understanding is that Claude Security can push results into Jira and Slack, and that scans can run on a schedule. Is that accurate?**

Both are correct. Anthropic's public beta release of Claude Security added scheduled scans, so teams can set a regular cadence for reviewing and acting on findings, and it can send scan results to Slack, Jira or other tools via webhooks. The release brought three other additions. A scan can target a particular directory within a repository. Findings can be dismissed with documented reasons, so that future reviewers can trust prior triage decisions. Findings can also be exported as CSV or Markdown for existing tracking and audit systems.